**`text_from_message` (Python, Claude API)**

`text_from_message` is a small Python helper that turns a full Claude API message object into readable text. It goes through `message.content`, keeps the blocks whose `type` is `"text"`, and joins their `text` values with newlines. It is useful when the final response has to be displayed to users.

```python
def text_from_message(message):
    return "\n".join(
        [block.text for block in message.content if block.type == "text"]
    )
```